**We just added our own encryption key to Claude Enterprise. Is it protecting data from this second on?**

Not necessarily. On Claude Enterprise, a customer-managed encryption key (CMEK) takes effect up to a day after you add it, so adding the key and the key being in effect are two separate moments.

The gap matters because coverage is measured from the later moment. Data written before your key takes effect is encrypted with Anthropic's key, not yours. Search works the same way: chats and project files are indexed under your key when they are added or updated after it takes effect. If you're planning a rollout to your members, allow for as much as a full day between adding the key and relying on it.